**Q: Claude is Claude wherever I call it, right? Why would a cost review care that we go through Bedrock?**

Feature availability varies by platform, so the platform filters which cost levers are possible at all. The `/claude-api cost-optimize` workflow establishes the target platform while setting scope, choosing among the first-party Anthropic API, Claude Platform on AWS, Claude Models on Google Cloud (Anthropic managed), Bedrock, Vertex, and Foundry. A lever here is any change that reduces spend, and one that depends on a feature your platform lacks is off the table however much it might save elsewhere. Identify Bedrock as your target at the start so that the plan holds only changes you can apply.